Halfway through having Claude Code draft an approach for a billing refactor, Aisha closed her laptop. She wants to return to planning rather than land in another mode. A Claude Code session that ended in plan mode resumes in plan mode from the terminal, so this is enough:

```bash
claude --continue
```

The same holds for `claude --resume <session-id>` and for `claude --resume <name>` when the name matches one session, provided `-p` is absent. Three things make the resumed session start in the permission mode a new session would start in instead:

- She passes `--fork-session`, which resumes a copy of the conversation.
- A deny rule removes the `ExitPlanMode` tool.
- The `permissions.denyInsteadOfPrompting` setting is on.

Passing `--permission-mode` or `--dangerously-skip-permissions` also overrides the restored mode.